Whether you administer a Claude Enterprise (claude.ai) organization or a Claude Console (Claude Platform) organization, your administrative requests start with the same prefix, `https://api.anthropic.com/v1/organizations/`. What differs is the key you authenticate with and which endpoints your organization type can reach. That shared prefix is the home of the Admin API, a single endpoint set whose availability is split by organization type.